At the end of a client project, a freelance consultant called Henrik is tidying up and wonders whether the Claude API has one way or two to retire a collection of credentials. The beta Vaults API, in which such a collection is a vault, offers two distinct operations: deleting and archiving.

They differ in both method and path:

```
DELETE /v1/vaults/{vault_id}            Delete a Vault
POST   /v1/vaults/{vault_id}/archive    Archive a Vault
```

Deletion uses the DELETE method on the vault's own path. Archiving uses POST on that path with `/archive` appended. Since the two are separate endpoints, Henrik's cleanup script has to name the one he intends: `DELETE /v1/vaults/{vault_id}` to delete the vault, or `POST /v1/vaults/{vault_id}/archive` to archive it.